**What exactly counts toward the thread cap in a Managed Agents multiagent session, and how do I get slots back?**

Every child thread counts, working or idle. In Claude Managed Agents (beta), each agent that the coordinator delegates to runs in its own thread, an isolated event stream with its own conversation history, and a session holds at most 25 child threads. Threads are persistent: a subagent that already reported keeps its prior turns so that the coordinator can send it a follow-up, and that idle thread still takes one of the 25 slots. With 4 subagents busy and 21 finished, the session is full. A long session makes room by archiving finished threads.